Hana is a technical writer checking a generated agent configuration for a Claude Code plugin. She wonders whether the text that says when the agent should be used ought to be a bulleted list, a set of worked cases or a plain paragraph.

In the AI-Assisted Agent Generation Template from Anthropic's plugin-dev plugin, that text is the JSON field `whenToUse`, and it is flat prose. It follows this pattern:

```
Use this agent when... Typical triggers include [scenario 1], [scenario 2], and [scenario 3]. See "When to invoke" in the agent body for worked scenarios.
```

The field states the condition, names typical triggers in a sentence, and closes with a pointer. Bullets appear in the "When to invoke" section of the system prompt, which becomes the body of the agent file. Hana therefore keeps `whenToUse` as running sentences and confirms that it ends with the pointer.